**Q: Our order-lookup service wakes on `session.status_idled`, answers the pending tool calls and goes back to sleep. Since we started creating Claude Managed Agents sessions with async tools, some lookups never get answered. What are we missing?**

A second way to see the calls. In a session created with `async_tools={"type": "enabled"}`, the agent keeps working while calls are open, and the session remains `running` as long as something else can continue. The `session.status_idled` webhook therefore might never fire for a call that is waiting on your service. You have two options to use alongside the webhooks: hold an event stream open on the session, or list the events of sessions whose status is `running`. Either way, answer each call once you see its tool-use event.